**Chain-of-thought examples for text-to-SQL with Claude: what format?**

In the Claude Cookbook guide "Text to SQL with Claude" (September 23, 2024), the chain-of-thought prompt, which has the model reason in steps, wraps each sample in an `<example>` tag, and all samples sit inside `<examples>`. Every example has three parts: a `<query>` with the natural language question, a `<thought_process>` of numbered steps, and an `<sql>` answer.

```
<example>
<query>List all employees in the HR department.</query>
<thought_process>
1. We need to join the employees and departments tables.
2. We'll match employees.department_id with departments.id.
3. We'll filter for the HR department.
4. We only need to return the employee names.
</thought_process>
<sql>SELECT e.name FROM employees e JOIN departments d ON e.department_id = d.id WHERE d.name = 'HR';</sql>
</example>
```

This shows the model the reasoning format to follow. The guide's Python function `generate_prompt_with_cot(schema, query)` includes two such examples, and its code uses `claude-sonnet-5-5`.